**Does the workspace service account listing still return accounts after they've been archived? I was planning to filter them out client-side.**

You don't need that filter. The Claude API's List Service Account Workspace Members endpoint, `GET /v1/organizations/workspaces/{workspace_id}/service_accounts`, omits the memberships of archived service accounts from its results, so they never appear in the `data` array. This also means the endpoint can't tell you whether an archived service account had a membership in the workspace.

An archived workspace is a different case from an archived service account. If the workspace itself is archived, the endpoint returns 400, and `GET /service_accounts/{id}/workspaces` is the request for auditing its memberships.